`time_bucket_width` limits the date range when `GET /v1/organizations/analytics/usage`, the Claude API's beta token usage endpoint, is grouped only by `claude_project_id` (the claude.ai Project ID, for Claude Enterprise organizations), only by Project tags, or by both. With "1h" buckets the range may span at most 3 days, and with "1m" buckets at most 6 hours. An API key of a parent organization is more restricted: it can group by `claude_project_id` only with daily buckets or no buckets, and it can't group by a Project tag.